**Editor's margin notes on a draft internal wiki page**

The draft explains European routing for Claude Models on Google Cloud (Google managed), Google's Claude offering in Agent Platform. Four sentences need changes.

> "Keeping requests in Europe means naming one region."

There are two options. A regional endpoint such as `"europe-west1"` sends requests only to that region and exists for single-region data residency or strict compliance mandates. The multi-region value `"eu"` sends them to any European Union region, with higher availability than one region offers. Its American counterpart is `"us"`.

> "Any Sonnet model works on `europe-west1`."

Regional endpoints stop at Claude Sonnet 4.6 and earlier models. Of the Sonnet IDs, that limit admits `claude-sonnet-4-6` and the deprecated `claude-sonnet-4@20250514`. It excludes `claude-sonnet-5`, `claude-sonnet-5-5` and `claude-sonnet-5-6` (Sonnet 5, 5.5 and 5.6), which need a multi-region or global endpoint.

> "All endpoints share one hostname."

List them separately. Regional hosts follow `{region}-aiplatform.googleapis.com`, while the multi-region hosts are `aiplatform.eu.rep.googleapis.com` and `aiplatform.us.rep.googleapis.com`. Tell cURL users that the endpoint type determines both the host and the `locations` segment of the URL. Tell SDK users that they choose the type with the region value at client creation, as in Python:

```python
from anthropic import AnthropicVertex

client = AnthropicVertex(project_id="MY_PROJECT_ID", region="eu")
```

> "Moving from regional to `eu` removes the surcharge."

It doesn't. On Claude 4.5 and later models, both types cost 10 percent more than the global endpoint. For the regional type, that premium reflects infrastructure costs for dedicated regional capacity.